# Decision guide: changing something in anthropic-sdk-rust that users may rely on

This guide applies the compatibility rules in the CLAUDE.md file of Anthropic's anthropic-sdk-rust repository. There, a breaking release means a major version, or a minor version while the library is below 1.0.

**Was the name ever released?** If it wasn't, rename it outright. A deprecated alias is not shipped for something that never went out.

**Are you renaming or removing a released name?** Keep the old name as a deprecated alias, and make the deprecation say what replaces it.

**Are you retiring an option before a breaking release?** The option keeps working, gets marked deprecated in the way the language does it, and is removed at the next breaking release. Passing it should fail only when the old behavior can't be honored at all.

**Are the signatures untouched while the behavior differs?** That can still be a break. CLAUDE.md treats runtime behavior as the contract, so a change users could depend on counts as breaking even when no check sees it. Such a change waits for a deprecation cycle or for the next breaking release.

**Are you adding a feature?** While it is switched off, requests, responses and errors have to be the same as before it existed. If it introduces implicit behavior, ship a way to disable that behavior.

**Is the change small but technically breaking?** Don't ask for a breaking release. Those are rare, a maintainer decides on them, and a small technical break doesn't warrant one. Describe the compatibility impact in the PR.